At a publishing house, whoever is free tests the new rights-checking agent by hand and pastes its answers into a spreadsheet. Grace, the engineering manager, sees that no two rounds are done quite the same way.

Anthropic's article "Don't let infrastructure slow down your agent build" (December 14, 2026) says hand testing fails at scale and makes runs incomparable. The fix is an evaluation harness, which runs test cases against the agent and scores the results.

In the article's week-one list, the request for it is a staffing request: a named engineer with time to build the runner and the first graders, the components that score each result. The team building the agent usually owns it, so this one falls to Grace. Lack of dedicated engineering bandwidth is what can slow it down, and she assigns a specific engineer and clears that person's schedule.